**The plugin object in the Claude Enterprise Plugins API**

The plugin object represents one plugin held in an organization's marketplace or in a member's personal marketplace. Six of its fields describe the served version, meaning the version that members currently receive: `display_name`, `description`, `manifest_version`, `content_scan`, `components`, and `reach`. The `reach` field takes one of `contained`, `privileged`, `remote`, or `null`. Because these values follow the served version, a single call to `GET /v1/organizations/plugins` shows what members are being served. The Plugins API is available to Claude Enterprise organizations only, not to Claude Console organizations or organizations with HIPAA readiness enabled.